**Why do I see `Beta`-prefixed types holding ordinary Files API responses?**

*C# SDK 12.44.0. The beta client's output matches the stable one, which seems odd.*

That is the intended behavior from your release onward. Each Claude SDK has a release in which the beta Files namespace changed in two ways: it stopped sending `files-api-2025-04-14`, and it began returning the same shapes as the stable namespace under type names prefixed with `Beta`.

| SDK | Changed in |
| --- | --- |
| C# | 12.44.0 |
| Go | 1.68.0 |
| Java | 2.59.0 |
| PHP | 0.45.0 |
| Python | 1.2.0 |
| Ruby | 1.67.0 |
| TypeScript | 0.122.0 |
| Rust | 0.1.0, its first release |

In earlier releases, the beta namespace's types match what `files-api-2025-04-14` returns.